**Do I need `refreshInbox: true` in every action result? I've been pasting it everywhere in the email-agent demo.**

The example templates don't use it everywhere. In the email-agent demo (anthropics/claude-agent-sdk-demos, TypeScript), a one-click action's handler returns an `ActionResult`. "Label Urgent Customer Support Emails" changes mail by labeling and starring it, and its successful result includes `refreshInbox: true` next to its counts:

```typescript
return {
  success: true,
  message: summaryMsg,
  data: {
    totalChecked: emails.length,
    urgentFound: urgentEmails.length,
    vipCount
  },
  refreshInbox: true
};
```

"Summarize CEO Weekly Updates" only reads emails and posts a summary, modifying nothing in the mailbox, and its result leaves `refreshInbox` out. To follow these two examples, include the flag when your handler alters emails and omit it when the handler only reads them.